Cmd+/ on Mac, or Ctrl+/ on Windows, opens the keyboard shortcuts list built into Claude Docs. Focus can be anywhere inside a doc when the keys are pressed. The list itself gives a second key for the same action, the question mark (?), and it shows that key for both Mac and Windows.